Approach B (Visual Estimation) in the pdf skill's FORMS.md, part of the anthropics/skills repository, locates fields on scanned PDF forms in five steps. B.1 converts the PDF to images. B.2 takes rough pixel estimates of labels, entry areas and checkboxes on each page image. B.3 refines those coordinates by zooming in. B.4 creates `fields.json`, the file describing each field, with the refined image coordinates. B.5 validates the bounding boxes before filling. The conversion command for the first step is:

```
python scripts/convert_pdf_to_images.py <input.pdf> <images_dir/>
```